**Where do I get a group's ID for a plugin pilot, and will my plugins key do?**

*My Enterprise Admin API key has `write:plugins` only.*

That scope covers changing installation settings (who can use a plugin) in the Claude Enterprise Plugins API, but not the lookup. Group IDs come from `GET /v1/organizations/rbac_groups`, which needs `read:rbac_groups`.

Where the key was created matters too: `write:plugins` acts only on the organization its key was created in. If your enterprise has several linked organizations, choose one of two setups:

- One key, created in the organization that holds the plugin, carrying both `read:rbac_groups` and `write:plugins`.
- A second key, created in that organization, used for the steps that change installation settings.